Before committing, an engineering director evaluating a coding assistant project wants to hear from a company that feeds large codebases to Claude under real rate limits.

Cognition offers one account. It is an applied AI lab and the maker of Devin, a collaborative AI teammate for engineering teams, and it was an early user of Anthropic's March 2025 token-saving API updates. Those included cache-aware Input Tokens Per Minute (ITPM) limits, under which cache reads for Claude 3.7 Sonnet stopped counting against ITPM. Co-founder and CEO Scott Wu said: "Prompt caching allows us to provide more context about the codebase to get higher quality results while reducing cost and latency. With cache-aware ITPM limits, we are further optimizing our prompt caching usage to increase our throughput and get more out of our existing rate limits."